Moving a request from a Slack channel into a group DM changes neither who may use Claude nor who pays. If an Owner limited Claude to people in the Claude organization, or on Enterprise to specific roles, that limit holds in the group DM, and the cost comes out of the organization's Owner-funded usage balance. These are the group DM rules of Claude Tag, the Team and Enterprise product that puts Claude in Slack.